Elena added `Agent(model:opus)` as a deny rule in Claude Code, then watched a subagent start on the Opus tier anyway. That call had named the model by its full ID.

In a `Tool(param:value)` rule, which blocks or prompts for a call based on an input parameter, Claude Code compares the value against the literal input Claude sends, before any normalization. `Agent(model:opus)` therefore matches the alias `opus` but not a full model ID. Elena can see the values actually sent by looking at the `tool_use` block in this command's output:

```bash
claude -p "Use a subagent on Opus to list the test files" --output-format stream-json --verbose
```

Skills work differently. A `Skill(skill:<name>)` deny rule matches the skill under any of its names, such as its alias or display name.